**Q: Doesn't adding an AI job to GitLab mean it runs on someone else's machines and sidesteps our review process?**

No on both counts. Claude Code for GitLab CI/CD (currently in beta) is secure by default because the job runs in your own GitLab runners, the machines that execute your pipeline jobs. It operates under your project's own branch protection and approvals.

Claude's results are committed back through merge requests, so the protections and approval rules that your project has configured remain in place for that work. The model itself is reached through the provider you choose: the Claude API, Amazon Bedrock or Google Cloud's Agent Platform.